Unit leaders own what their teams can absorb, so an admin planning a Claude Enterprise rollout brings them draft checkpoints to finalize together instead of settling them alone. The draft names the group likeliest to lag and the first action to take if its number stays flat. All of this can happen before members are given access, as part of setting the rollout's pace goal, which says which groups should be active by when.